**I'm writing a parser for Claude Plugins API responses. After I remove a Plugin installation setting, do I get back an `id` for the deleted object?**

There is no `id` field. A successful call to Remove Plugin Installation Setting (`DELETE /v1/organizations/plugins/{plugin_id}/installation_settings/{target}`, Claude Enterprise organizations only) returns a `BetaDeletedPluginInstallationSetting` object, which identifies what was removed by naming the Plugin and the target. It has three fields: `type`, whose value is always `plugin_installation_setting_deleted`; `plugin_id`, the Plugin's ID; and `target`, which says whose setting was removed. A 200 response for the organization-wide setting looks like this:

```json
{
  "plugin_id": "plugin_01JyHfbRkZvD1gW7oTqXc3Ne",
  "target": {
    "type": "organization"
  },
  "type": "plugin_installation_setting_deleted"
}
```

Note that `target` is an object in the response, though it is a string in the path.